**Timeline: AIG's Adoption of Claude**

The following sequence comes from Anthropic's customer case study of the insurer AIG, "Reinventing commercial underwriting."

**2023: the problem is identified.** AIG saw that manual work was holding back its underwriting, the assessment and pricing of risks. Brokers, clients and third parties sent data in many formats, and taking it in and reviewing it was slow. Some applicable submissions (requests for coverage) went unreviewed because the company lacked the resources to reach them all. AIG believed it was missing growth opportunities as a result and set out to put AI at the core of its underwriting business.

**The build: starting on Claude 2.0.** Working with Anthropic, AIG created Underwriting by AIG Assist. Claude 2.0 was the model it began with. The tool was meant to process and analyze data from all submissions received in whichever lines of business it was deployed.

**March 31, 2026: eight business lines.** As of this date, eight AIG business lines were using Claude. The case study says that AIG had expanded Underwriting by AIG Assist to those eight lines over the preceding year and that it was continuing to scale the tool across the company.

**Under exploration: access for engineers.** At the time of the case study, AIG was exploring whether to provide Claude Code to its software engineers. The deployment would run through Claude Enterprise, together with the governance controls that a regulated insurer requires. The case study presents this step as something AIG was exploring, and it reports no completed rollout.